Before spending an afternoon on dashboards, a freelance backend developer wants to be sure Claude Code on his laptop reports usage data at all. He would like a test that takes a minute and needs no servers.

Kashyap Coimbatore Murali's Claude Code ROI guide starts with such a check. It turns telemetry on, sends the OpenTelemetry metrics straight to the terminal, and runs a single prompt:

```bash
export CLAUDE_CODE_ENABLE_TELEMETRY=1
export OTEL_METRICS_EXPORTER=console
export OTEL_METRIC_EXPORT_INTERVAL=1000 
claude -p "hello world"
```

`CLAUDE_CODE_ENABLE_TELEMETRY=1` enables telemetry, `OTEL_METRICS_EXPORTER=console` chooses the console as the destination, and `OTEL_METRIC_EXPORT_INTERVAL=1000` sets the export interval. If it works, metrics print to the console, beginning with resource attributes and including a metric such as `claude_code.cost.usage`. The guide runs this verification before setting up Prometheus.